**Plan: redeploy the latest setup file over our existing EFS bucket so its fixed-name roles can handle Transcripts. Any objections?**

Yes, don't do that. In Enterprise Frontier Safeguards (EFS, beta), a customer-owned bucket with fixed IAM role names like `anthropic-efs-ingest` is unable to receive Transcripts and Safety Cases. Saving again won't change the result, and the setup file must not be used to update that bucket's setup.

Move to a new bucket instead. Choose it for both **Sealed Safety Data storage** and **Safety Case and Transcript storage**, and only then save the workspace. If you're on Claude Platform on AWS, ask your Anthropic account team before taking any of these steps.